**Q: Our organization has its own plugin marketplace. If I set a default install setting on it through the beta Claude API, it should also apply to plugins we add next month, right?**

Yes. The Update Plugin Marketplace endpoint in the beta Claude API sets the default installation setting of one of the organization's own plugin marketplaces. An installation setting says which members a Plugin is for. Every Plugin in that marketplace that has no setting of its own receives the default as its organization-wide setting, and that includes Plugins added later.

```
POST /v1/organizations/plugin_marketplaces/{marketplace_id}
GET  /v1/organizations/plugin_marketplaces/{marketplace_id}
```

The `POST` call sets the default. A `GET` on the same path is Get Plugin Marketplace, which retrieves a plugin marketplace by its ID.